Docsworth, a Claude Code plugin in the Claude marketplace, includes skills for runbooks alongside its MCP server. The listing gives these skills three jobs: drafting runbooks, updating them and verifying them. All three are done through PRs, meaning pull requests. The runbook skills form part of what the Docsworth listing presents as team-owned, verified engineering knowledge for Claude Code.